**I approved the browser request for the Claude for Government Web import and went back to Claude Desktop. Is the import running now, or is there more to click?**

There is more to do, since signing in doesn't start the import. In Claude Desktop's import dialog:

1. Check that the email address shown is your work address.
2. Click **Fetch export** and wait until the download of your chats and projects finishes.
3. Click **Continue** and review what will be added.
4. Click **Import**.

That last click begins copying your Claude for Government Web data into Claude Desktop, and the import can take a few minutes. When the dialog reports what it brought over, click **Done**.